Right after a deployment pipeline pushes a new build, call-center agents at an airline report that their rebooking helper has vanished from Claude. The organization has content scanning turned on.

The Claude Enterprise Plugins API explains the gap. For an unpinned, organization-owned plugin with content scanning on, a version uploaded through the API is normally served at once. A version served at once can leave members without the plugin while its scan runs and after a scan fails. Publishing behaves differently: a version a member or administrator publishes into the plugin is served and pinned when the publish goes through.

To control timing, the pipeline can pin the plugin by choosing the served version with `POST /v1/organizations/plugins/{plugin_id}`. Later API uploads are then stored and not served until someone chooses them. Pinning is permanent; a plugin cannot be unpinned.